An associate spent an afternoon reading the background write-up on a company at the start of a coverage project. Now that the full report is about to be put together, he wants to know whether that text will be rewritten or condensed.

Under the initiating-coverage skill, in the equity-research plugin of Anthropic's financial-services GitHub repository, it is meant to carry over. The Task 5 (Report Assembly) workflow tells Claude to copy all the "Company 101" content from Task 1 verbatim into the final report. Task 1 is the company research step, and its document runs 6-8K words.

Rewriting that content is first on the workflow's numbered list of pitfalls, which says to use it almost verbatim, only reformatting it and adding charts. The workflow directs Claude's writing effort to the quantitative sections instead: projections, scenarios and valuation.